**Comparison: what sets the work in motion in three financial services designs**

Three architectures in Anthropic's financial services guide to building autonomous AI agents assign an AWS service the job of deciding when something happens. The trigger, its condition and the stored data differ in each.

| Design | Triggering service | Condition | What it starts |
|---|---|---|---|
| Real-time fraud monitoring | AWS Lambda | High-risk transactions | Claude's analysis |
| Portfolio risk assessment and rebalancing | Amazon EventBridge | Market events or client changes | Claude's analysis |
| Customer service escalation | Amazon Connect | Sentiment and complexity scores | Escalation workflows, when needed |

In fraud monitoring, speed is the defining figure. The guide says Claude in Bedrock processes millions of transactions per second with sub-100ms response times, with Bedrock's streaming inference and Amazon Kinesis Data Streams combined to examine transaction patterns, merchant profiles and customer behavior. Amazon DynamoDB keeps the real-time fraud scores, enabling instant decisions that weigh security against customer experience.

Portfolio monitoring runs 24/7. Once triggered, the analysis evaluates thousands of scenarios with Monte Carlo simulations, and Claude explains its recommendations with tax implications, transaction costs and client constraints in view. RDS stores those constraints, while Amazon S3 holds the audit trails.

Escalation is the guide's human-in-the-loop case, where a complex issue is handed off. Claude writes a detailed summary of the history, the resolutions already attempted and its recommendations. Lambda appears here too, in a different role: its functions enable real-time expert guidance without interrupting the customer experience.